`ANTHROPIC_API_KEY` and `PROMPT` are the two environment variables passed to the `research-agent` image when the claude-cookbooks research agent from Anthropic runs in ephemeral mode, the Tier 1 Local Docker path that handles one prompt and exits. The first carries the API key and the second carries the single question:

```bash
docker run --rm \
  -e ANTHROPIC_API_KEY="$ANTHROPIC_API_KEY" \
  -e PROMPT="What is the Claude Agent SDK?" \
  research-agent
```

No server is started in this mode.